A factory's remote-desktop rig can capture only the whole screen at one fixed size. Its developer answers each request for a close-up with an error and assumes that is good enough.

All 17 members of Claude's computer use toolset, `computer_toolset_20260801`, are enabled by default. That includes `zoom`, which returns one region at full resolution. An environment that can't produce zoom images should withhold the member rather than leave it enabled and return errors. The `configs` parameter holds per-member settings keyed by member name:

```json
{
  "type": "computer_toolset_20260801",
  "configs": { "zoom": { "enabled": false } }
}
```

Members omitted from `configs` keep their defaults. The executor still needs a fallback: if a call arrives for a member that was withheld or isn't implemented, the application returns a `tool_result` with `is_error: true` for that block.